**Is there a way to have a workspace's data sit in our cloud account rather than with Anthropic? What's the feature called?**

The feature is customer-owned storage, which is part of Enterprise Frontier Safeguards (EFS). EFS is currently in beta. With customer-owned storage, a workspace's data is kept in a bucket that lives in your own cloud account, and it is not kept in Anthropic-managed storage. Two bucket types are covered: Amazon S3 and Google Cloud Storage. In both cases you create the bucket yourself, encrypt it with a key that you create, and give Anthropic access to it. On Amazon S3 that access comes from roles, and on Google Cloud Storage it comes from grants to Anthropic's accounts.